Grace manages team onboarding at a game studio that uses Claude Enterprise. She wants a report showing which roles are tied to each access group, and her draft report has room for only one role per group.

The Claude API's List RBAC Groups endpoint, `GET /v1/organizations/rbac_groups`, supplies the data. It is a beta organization endpoint, available to Claude Enterprise organizations only. In its sample response, a group named `"Engineering"` carries a `role_ids` field, which is an array of RBAC role IDs:

```json
"name": "Engineering",
"role_ids": [
  "rbac_role_016J8xVtKpDq3Wy9ZmN2hR4s"
]
```

The sample holds a single entry, but the field is still an array, so Grace's report should read it as a list instead of one value. The entries are ID strings such as `rbac_role_016J8xVtKpDq3Wy9ZmN2hR4s`, not role names.